Local stdio MCP servers can do OAuth by opening a browser, catching the redirect on a localhost port and storing the token in the OS keychain. Anthropic's `build-mcp-server` skill calls this fragile: it breaks in headless or remote environments, every user has to redo the flow, and there is no central token refresh or revocation. The skill advises leaning hard toward remote HTTP when OAuth is required. If local plus OAuth must ship, `@modelcontextprotocol/sdk` includes a localhost-redirect helper, and MCPB, which bundles the server with its runtime, is the right packaging because the runtime is then predictable.